A podcast producer is ready to bring on an audio editor, but one question holds her back. If an AI assistant helps her with the search, where does the agreement get made, and where does the money change hands?

The listing for the Upwork plugin in the Claude marketplace divides the work in one sentence: "Claude handles the drafting and matching, while hiring, contracts, and payments stay on Upwork." By that account, Claude has two jobs, which are writing drafts and matching people with work. Three things remain on Upwork itself: the hiring, the contracts and the payments. For the producer, this means that Claude can help with the wording of her job post and with matching her to editors, while the hire, the contract with the editor and the editor's pay are all kept on Upwork.